Whether a URL that appears in the text of a user message may be fetched by the `web_fetch` tool is configurable in the Claude Managed Agents beta API. To allow such URLs, send the string "all" or the equivalent object. To exclude them, send the string "none" or its object.

```json
{"type": "all"}
{"type": "none"}
```

Although both spellings are accepted as input, the object is the form that appears in responses. The type describing this input is `BetaManagedAgentsWebFetchURLSourceUserInputParams`.